**Questions and answers about the Spotify Ads API plugin**

**What is it for?**
It is a Claude marketplace plugin for managing Spotify advertising with natural language and OAuth. Its stated range covers ad campaigns, audiences, measurement, account access, assets and reporting. Creating campaigns, ad sets and ads, pulling reports and handling OAuth all happen through conversation.

**Where is it listed?**
The listing is at claude.com/marketplace/plugins/spotify-ads-api.

**What does the "Verified" label on the listing mean?**
"Verified" is the plugin's developer tier. It indicates that the plugin comes from a developer whose identity Anthropic has verified.

**Which part administers businesses and ad accounts?**
The account-admin component does. Its listed jobs include discovering businesses and accounts, creating new businesses or ad accounts, and listing members. It can inspect or update profile and billing fields as well, limited to the fields that are supported.

**What else does the plugin include?**
Alongside account-admin, the listing names Spotify Ads API Reference, ads, assets, audiences and build-campaign.

**Does it come with an agent?**
Yes. The included agent is named spotify-ads-request-builder.

**What is the PreToolUse entry?**
PreToolUse is the last item among the plugin's listed contents, and the listing describes it as running before a tool call.